Suppose a tool needs a mandatory city and state and an optional output unit of celsius or fahrenheit. For the Claude Messages API, each input is listed under `properties` with a `type` and a `description`, and the mandatory one is repeated in `required`:

```json
{"name": "name", "input_schema": {"type": "object", "properties": {"location": {"description": "The city and state, e.g. San Francisco, CA", "type": "string"}, "unit": {"description": "Unit for the output - one of (celsius, fahrenheit)", "type": "string"}}, "required": ["location"]}}
```

That description of inputs is the `input_schema`, and together with `name` it forms one entry in the request's `tools` array.